**If my tool throws inside the Claude SDK tool runner, does the whole loop crash? And does Claude see my stack trace?**

Neither happens by default. The tool runner, the beta helper that executes tools when Claude calls them, catches the exception and converts it to a tool result marked `is_error: true`. That result goes back to Claude, which can then respond to the failure appropriately.

As for content, the result holds the exception's message. In the Python SDK it includes the exception's type along with the message. The full stack trace is left out. To halt early on a failure, Python and TypeScript let you inspect tool results inside the loop before they are sent.